**Helm commands to shut down a single cluster's install of a Claude Enterprise MCP tunnel, please.**

Scale to zero, wait for the gateway pods to disappear, then uninstall. Use the departing install's own cluster context, and its own name if it isn't `mcp-tunnel`:

```bash
kubectl -n mcp-tunnel scale deployment/mcp-tunnel --replicas=0
kubectl -n mcp-tunnel wait --for=delete pod --timeout=330s \
  -l app.kubernetes.io/instance=mcp-tunnel,app.kubernetes.io/component=gateway &&
  helm uninstall mcp-tunnel -n mcp-tunnel
```

The `&&` means that the uninstall runs only after a successful wait. Should the 330-second wait time out, look for a stuck pod with `kubectl -n mcp-tunnel get pods` before running the commands again. Do this only after a test call has succeeded on a remaining install. Argo CD and `kubectl apply` installs omit `helm uninstall` and the `&&` before it.